The wrong key got picked. Setting up a crossword-hint service on the Claude API, a developer attached an encryption key belonging to another department and now searches the workspace settings for a way to swap it.

No swap exists. A customer-managed encryption key (CMEK), which stays in your key management service (KMS), is permanent for the workspace it is attached to. The route on Claude Platform goes through a second workspace:

1. Create a new workspace.
2. Give it the correct key, or no key if the team would rather stop using CMEK.
3. Move the service's traffic to the new workspace.

Leave the original key intact while the old workspace's data still matters, since Anthropic can't recover data whose key has been deleted. This route applies to Claude Platform only; on Claude Enterprise, an organization has no way to change keys or stop using CMEK.